During a four-hour evening show, a radio station's request line sends listener texts to the Claude API every minute or two, each with the same long music library description. The developer budgeted for storing that description anew twelve times an hour, assuming a fixed countdown.

Prompt caching doesn't work on a fixed countdown. Each cache read resets the entry's timer at no additional cost, on both the 5-minute and the 1-hour TTL (time to live). When requests sharing a prefix start less than 5 minutes apart, a 5-minute entry stays warm indefinitely. One write followed by reads can carry the whole show:

```json
"system": [
  {"type": "text", "text": "<music library>", "cache_control": {"type": "ephemeral"}}
]
```

Two conditions apply: the prefix must stay byte-identical, and the gap is measured from one request's start to the next one's start.